**I asked Claude for a color-coded Word document and the preview in the chat looks plain. Did it ignore my request?**

The preview can't tell you that. When Claude creates a Word document, its in-chat preview shows only the basic structure. The full formatting, color-coding and design elements are in the actual file and don't appear in the preview. Download the document and open it to see its true form. For a literature review roadmap color-coded by study type, for instance, the opened file is where you judge the colors and layout. It is also where you make your edits.